Automatic summarization at a token threshold comes with tighter rules once a Claude conversation runs as a message thread. The request has to pause after the summary is written, and it cannot supply its own summarization prompt, although it can pick the threshold. In API terms, the beta `compact_20260112` edit needs `pause_after_compaction: true` and no `instructions`, with `trigger` left to you. Other combinations are rejected with a 400 error. The platforms that offer this for threads are Claude in Microsoft Foundry, Claude Platform on AWS, and the Claude API.